**Our org uses customer-managed encryption keys and gets schema-enforced JSON from Opus 5.5. Will that keep working on Fable 5.2?**

It won't. In an organization with customer-managed encryption keys (CMEK), structured outputs are supported on Claude Opus 5.5 but not on Claude Fable 5.2. For each Messages API request you move to `claude-fable-5-2`, take out both `strict: true` and `output_config.format`. Your own code then has to validate the model's output, so add that validation as part of the migration. This restriction concerns CMEK organizations specifically; elsewhere Claude Fable 5.2 supports structured outputs, subject to its schema complexity limits.